Developers looking for breakout rooms in the Zoom Video SDK will find the feature under another name. Rooms are created from a list of names, retrieved, opened, messaged all at once and finally closed together. The SDK calls these rooms "Subsessions", and the Zoom plugin for Claude shows every step on the client returned by `client.getSubsessionClient()`.

```javascript
const subsessionClient = client.getSubsessionClient();

await subsessionClient.createSubsessions(['Room 1', 'Room 2', 'Room 3']);
await subsessionClient.openSubsessions(subsessionClient.getSubsessionList());

// Message every room, then close them all
await subsessionClient.broadcast('Please return to main session in 5 minutes');
await subsessionClient.closeAllSubsessions();
```